Links to Claude Code cloud or Remote Control sessions that once worked can stop opening because of an organization-wide change, with nothing altered on the session itself. One cause to check is whether the organization has switched sharing off. If so, an Owner needs to re-enable it, and the control to ask about is **Share cloud sessions** under **Organization settings > Data and privacy**.